# Briefing: the five questions you will be asked at preflight

If you run the `modernize-preflight` command of the code-modernization plugin for Claude Code, expect five questions in what the command calls Check 0. Their answers cannot be found in the code. The command's reasoning is that the most expensive modernization mistakes are things a person who knows the system answers in seconds. Claude is told to ask only these five and add none.

1. **Scope.** Is this the complete system or one slice of a larger codebase? For a slice, what outside it depends on code inside it, and is breaking those consumers acceptable?
2. **Build and test locally.** Can this environment restore, build and run the tests, and roughly how long does the full CI pipeline take?
3. **Bespoke build infrastructure.** Is there an internal package feed, a code generator or a wrapper around the standard build tool that a newcomer would not guess, and where is it documented?
4. **Prior attempts.** Has anyone tried this before, and what went wrong?
5. **Off limits.** Is anything not allowed to change in this pass?

The questions are to arrive through AskUserQuestion, a pop-up tool, and never as chat text. That tool takes at most four questions per call, so questions 1–4 come in one call and question 5 in a second. Each offers a "Don't know" option, and you may type an answer instead. The remaining checks run while the pop-up is open, since none of them needs your answers.

All five questions are written to the **Answers** section of `PREFLIGHT.md`, with your words verbatim so that no caveat is paraphrased away. A question you skip, or one that could not be asked (as in a headless run), is marked "an open item the human must fill in".